A 17-year-old could not take part, and neither could an employee of Anthropic, PBC or its affiliates, or an immediate family member of such an employee. Anyone else needed to be 18 or older, hold a registered Claude.ai account and live in an eligible location. Those conditions determined who could join the 2025 referral promotion called the Claude 4 Invite Sweepstakes.